**I'm writing a small wrapper around Claude's token counter and want to expose every field. I assumed it only takes the messages and a model name. Am I missing anything?**

You are missing seven optional fields. The request body of the Claude API's `POST /v1/messages/count_tokens` endpoint takes `messages` (an array of MessageParam objects, the input messages) and `model`, and it also accepts:

- `cache_control`: top-level cache control
- `output_config`: options for the model's output, such as the output format
- `speed`: the inference speed mode
- `system`: the system prompt
- `thinking`: the configuration for Claude's thinking
- `tool_choice`: how the model should use the provided tools
- `tools`: definitions of tools that the model may use

Your wrapper can treat `messages` and `model` as the core of the request and pass the other seven through when a caller supplies them.